# Able to open a Claude Tag setting, unable to change it

A role in a Claude organization can grant entry to the Claude Tag settings without allowing every change there. When you edit a setting outside your role's permissions, the old value stays, and an Owner of the organization is the person to ask. This happens at `claude.ai/admin-settings/claude-tag` and on the **Admin** tab of a channel's Configure page, where the error reads "You don't have permission to change this setting. Your previous setting is unchanged."